A bike-share operator's planning console needs two controls: one that halts a single helper agent rebalancing a neighborhood's docks, and one that halts everything.

Both map to the same event in Claude Managed Agents (beta). In a multiagent session each agent runs in its own thread, and the `session_thread_id` field decides how far a `user.interrupt` reaches. In Python:

```python
# halt one helper
client.beta.sessions.events.send(
    session.id,
    events=[{"type": "user.interrupt", "session_thread_id": thread_id}],
)

# halt every non-archived thread
client.beta.sessions.events.send(
    session.id,
    events=[{"type": "user.interrupt"}],
)
```

The first form targets only the named thread. The second interrupts all non-archived threads in the session, including the primary thread.

If the agent has dynamic workflows turned on, which let it start workflow runs for work with many pieces, separate rules determine what an interrupt does to open runs and their threads.